# How to add the advisor tool to a Claude Opus 5.5 agent in Python

The advisor tool is a beta Claude API feature through which the request's model (the executor) gets planning guidance from a second model (the advisor).

**1. Pick a valid advisor.** A `claude-opus-5-5` executor follows the same rule as `claude-opus-5-6`, `claude-sonnet-5-6`, `claude-opus-5`, `claude-fable-5` and `claude-mythos-5`. The options are `claude-opus-5`, `claude-opus-5-5`, `claude-opus-5-6`, `claude-fable-5`, `claude-mythos-5`, `claude-fable-5-1`, `claude-mythos-5-1`, `claude-fable-5-2` and `claude-mythos-5-2`. A `claude-sonnet-5-6` executor may additionally name itself.

**2. Define the tool.** Pass it in `tools` to `client.beta.messages.create(...)` with `betas=["advisor-tool-2026-03-01"]`.

```python
advisor = {
    "type": "advisor_20260301",
    "name": "advisor",
    "model": "claude-fable-5-1",
    "max_uses": 2,
}
```

**3. Ask for the consultation in the prompt.** Claude Opus 5.5 does not accept forced `tool_choice`. Neither do Claude Opus 5.6, Sonnet 5.6, Sonnet 5.5, Fable 5.1, Mythos 5.1, Fable 5.2 or Mythos 5.2. Write an instruction such as "Check your plan with the advisor before editing files."

**4. Inspect the nested type.** Success and failure both arrive in an `advisor_tool_result` block. Its `content` is `advisor_result`, `advisor_redacted_result` or `advisor_tool_result_error`, and the advisor model determines which of the first two a success uses.

**5. Handle failed consultations.** With the cap above, a third consultation in one request produces `max_uses_exceeded`. The other `error_code` values are `prompt_too_long`, `too_many_requests`, `overloaded`, `unavailable`, `execution_time_exceeded` and `model_not_found`.

```python
for block in response.content:
    if block.type == "advisor_tool_result":
        if block.content.type == "advisor_tool_result_error":
            print(block.content.error_code)
```